**How to prepare scripts and CI for the February 16, 2027 auto mode change**

Anthropic's deprecation notice of December 18, 2026 said that auto mode will require server-side safety checks from February 16, 2027, when client-side checks stop working. Automation needs attention ahead of that day, because Anthropic warned that scripts, CI (continuous integration) jobs and runners may fail without the updates, sometimes with no clear error, and that access to auto mode may be lost.

1. **Find every place that runs Claude Code from a script.** Search scripts and CI definitions for this command:

```
claude -p
```

Update Claude Code in each location where it appears. The Claude Code version that Anthropic named for keeping auto mode is 2.1.345 or later.

2. **Check the Agent SDK version by language.** The two SDKs have different minimums:

| Agent SDK | Minimum version |
|---|---|
| TypeScript | 0.3.345 |
| Python | 0.2.192 |

A project that uses both languages has to meet both numbers.

3. **Check GitHub Actions workflows.** Two choices satisfy the requirement. A workflow can use `@v1`, or it can use v1.0.298 or later. A workflow pinned to a release earlier than v1.0.298 needs its reference changed.

4. **Finish before February 16, 2027.** That is the day the server-side requirement starts, and the updates are meant to be in place beforehand.